**Claude Tag memory as a place to try rules**

Memory in Claude Tag, the notes Claude saves for later threads, can hold a rule, though more loosely than channel instructions do. That makes it the quick way to try a rule out. Tell Claude "keep replies under six lines" in the channel, and it saves the rule to memory and follows it. Once the rule has settled, move it into the channel instructions, which a person writes and Claude reads in every new thread. Without edit access to the instructions, ask whoever manages Claude Tag for the channel to promote it.